# Shipping and stewarding a pull request in Claude Code

Claude Code has two commands for carrying a change through review. `/ship` opens a pull request or merge request on GitHub, GitLab, Bitbucket, or Azure DevOps. Claude reviews the change and then continues to work on the pull request from your session. That continuing work is called a *watch*. `/steward` covers the case where the pull request is already open: it starts a watch on the existing one.

Both commands are strict about how they are started, and each restriction has its own message.

**You type the line.** The command must come from a line that you enter at the Claude Code prompt. Otherwise it prints `Nothing started. /ship starts only from a line that you type`, the same wording for `/steward`, or a message that opens with `Nothing started. This line`.

**You started the session.** The message `This session was started by another session` means that the command has to be run again in a session that you launched yourself.

**The session is a kind that supports it.** Somewhere such as `claude -p`, the reply is `Nothing started. Claude Code's built-in /ship doesn't start in this kind of session`, and `/steward` gives the equivalent. Run `claude` in a terminal and type the command there.

**The message isn't queued.** A queued message can't start either command. When you see `/ship can't start from a queued message` or `/steward can't start from a queued message`, wait until Claude has finished and run the command again.